**Did Anthropic move up its post-quantum timeline? And where does a security team begin?**

Anthropic has a plan to do so. Earlier in December 2026, the US government urged organizations to move to NIST's post-quantum standards as soon as possible, and Anthropic joined others in the industry in strongly supporting that guidance. Its joint statement with OpenAI included a plan to move Anthropic's own migration up to the first half of 2027, with critical systems finishing earlier. For other security teams, Anthropic's post "Seven security projects for defenders to start now" (December 18, 2026) suggests a first step: name an owner for the post-quantum cryptography (PQC) migration and start an inventory that covers both key exchange and signatures.